Enterprise Frontier Safeguards (EFS, in beta) has restrictions tied to health data. An organization that has HIPAA readiness turned on can't get EFS. On Claude Platform, accepting the terms grants EFS access only to organizations that don't process protected health information (PHI). Holding a Business Associate Agreement (BAA) with Anthropic leaves that PHI rule unchanged.